**Retry now, or gather answers first?**

Ingrid is adding MCP (Model Context Protocol) support to an accounting app. Her client resends any unfinished call straight away, and one server keeps asking for the same missing department name.

The replies are `InputRequiredResult` responses from Multi Round-Trip Requests in the MCP 2026-07-28 specification, and the right move depends on one field. If the result contains `inputRequests`, a map of requests from the server, the client MUST construct the requested inputs before retrying the original request. If the result has no `inputRequests`, the client MAY retry immediately.

Ingrid adds a branch. When questions are present, the app prompts the user and builds an `InputResponses` map under the server's keys, such as this one for a key named `department`:

```json
{
  "department": {
    "action": "accept",
    "content": {
      "name": "Sales"
    }
  }
}
```

Only then does it retry.